**Q: Am I right that the Zoom Phone routing rules endpoints let me list, add, read, change and delete rules?**

Yes. The Routing Rules tag of the Zoom Phone API has five operations, and the rules it covers are directory backup routing rules. According to the inventory in the partner-built Zoom plugin for Claude, two operations work on the collection and three work on a single rule identified by `routingRuleId`:

```
GET    /phone/routing_rules                   listRoutingRule
POST   /phone/routing_rules                   addRoutingRule
GET    /phone/routing_rules/{routingRuleId}   getRoutingRule
PATCH  /phone/routing_rules/{routingRuleId}   updateRoutingRule
DELETE /phone/routing_rules/{routingRuleId}   deleteRoutingRule
```

Updates use PATCH. The list operation's ID is singular, `listRoutingRule`, even though it lists rules.